`int8` and `uint8` are two values of `output_dtype`, the parameter that selects the data type of embeddings on Voyage AI models that support quantization (conversion to lower precision). Either one makes each embedding a list of 8-bit (1-byte) integers. They differ in range: `int8` values run from -128 to 127, and `uint8` values run from 0 to 255. Compared with 32-bit floats, 8-bit integers reduce storage, memory, and costs by 4x.